A QA analyst at a real estate firm finds that virtual home tours sometimes fail in the browser. The tours are built on Zoom's Video SDK, and he wants to attach the right evidence so the ticket is not sent back.

The last step of the Zoom plugin's Video SDK triage intake, a reference in that Claude plugin, lists what to gather. It asks for minimal reproduction steps and for SDK logs, and for the logs it points to this file:

```
general/references/sdk-logs-troubleshooting.md
```

Web issues need more. The intake also asks for the browser, the OS and console errors, and, if relevant, whether SAB/crossOriginIsolated is configured. Because his failure is on the web, the analyst's ticket includes the steps, SDK logs, browser, OS and console errors, and adds the SAB/crossOriginIsolated status if it bears on the problem.